**`ext-` repositories in the MCP GitHub organization**

The `ext-` prefix marks the repositories that hold official Model Context Protocol (MCP) extensions, which are optional additions to the MCP specification. These repositories sit inside the Model Context Protocol GitHub organization at github.com/modelcontextprotocol. Examples include `modelcontextprotocol/ext-auth` and `modelcontextprotocol/ext-apps`. A single `ext-` repository can contain several related extensions, and those extensions can be at different lifecycle stages.